Published results or strong progress, dead-end projects avoided, a career aligned with goals, and time well-spent: these four are what a researcher is expected to see two years on from using a particular problem-selection framework. Publication is not the only form the first outcome can take, since strong progress is listed as an alternative. The list of 2-year expected outcomes comes from scientific-problem-selection, a skill within Anthropic's bio-research plugin in the knowledge-work-plugins GitHub repository.